Hotel managers paste anywhere from fifty to several thousand guest reviews into a feedback digest tool. The developer has been guessing the input size from character counts to decide how much output to request, and the guesses are often off.

The Claude Messages API makes the guess unnecessary. A request can ask for the most tokens possible without knowing the exact input size. If generation fills the model's context window before reaching `max_tokens`, the response ends with `stop_reason: "model_context_window_exceeded"`.

Such a response is still valid, though the context window limited it. The tool should treat it as truncated, for instance by adding a notice that the digest is incomplete.

Claude 4.5 and later models can return this value. Earlier models need the beta header `model-context-window-exceeded-2025-08-26`. A request that enables Resumable Messages (beta) follows that feature's steps for this stop reason.